The Enterprise AI Transformation Guide includes material on Anthropic's own use of AI in addition to its three-step approach for enterprises. The foreword says the guide will share how teams at Anthropic deploy AI across functions. The range that it gives runs from engineering and legal teams to marketing and HR.